**Could someone paste a full, working HTTP request to Claude Opus that I can run in bash? My key is already in `ANTHROPIC_API_KEY`.**

This is a complete `POST` to the Messages API, the Claude API endpoint that takes a conversation and returns Claude's reply:

```bash
curl https://api.anthropic.com/v1/messages \
  -H "content-type: application/json" \
  -H "x-api-key: $ANTHROPIC_API_KEY" \
  -H "anthropic-version: 2026-10-21" \
  -d '{
    "model": "claude-opus-5-6",
    "max_tokens": 1000,
    "messages": [
      {"role": "user", "content": "Suggest three names for a bakery."}
    ]
  }'
```

It sends three headers: `content-type` declares JSON, `x-api-key` carries your key, and `anthropic-version` is set to `2026-10-21`. The body names the model `claude-opus-5-6`, sets `max_tokens` to 1000, and holds a `messages` array with one `user` entry. Swap the `content` string for your own question. The reply comes back as JSON.